An asset sale, a merger or a change of control raises a question for a portfolio of leases: which of them need the landlord's consent? Answering it across the whole portfolio is called a consent sweep in one Claude marketplace listing. The commercial real estate connector that the listing describes as running these sweeps is CREparser Deal Review.